Cross-user data exposure can occur when an application lets people name, by ID, the stored file that Claude should read. A person who submits the ID of someone else's upload would get to read that content, because files are not scoped to end users. The identifier at issue is the `file_id` of the Claude Files API, and it must never come from an end user or any other untrusted source. The application should resolve it on the server from its own mapping of users to files.